# Worked example: pinning a Claude Code marketplace plugin to a commit

A maintainer lists a plugin in a Claude Code `marketplace.json` and wants every user to get one reviewed commit. The plugin occupies `plugins/linter` in a shared tools repository on GitLab.

**Selecting the type.** An entry's `source` offers three git-based types. The `github` type takes `repo` in `owner/repo` form, `url` accepts any git repository by its `url`, and `git-subdir` takes `url` and `path` to fetch a single subdirectory with a sparse checkout. Only one folder is needed here, so `git-subdir` fits.

**Adding the pin.** All three types accept `ref` and `sha`. The `ref` field names a branch or tag, and the repository's default branch is used when it is omitted. The `sha` field holds a full 40-character lowercase commit SHA.

```json
{
  "name": "linter",
  "source": {
    "source": "git-subdir",
    "url": "https://gitlab.example.com/team/tools.git",
    "path": "plugins/linter",
    "ref": "release-3",
    "sha": "a1b2c3d4e5f60718293a4b5c6d7e8f9012345678"
  }
}
```

Since both fields are present, Claude Code checks out the `sha`. New commits on `release-3` do not change what this entry installs.

**A branch cleanup later.** Suppose `release-3` is merged and deleted upstream. On most git hosts, GitHub, GitLab, and Bitbucket among them, installation still succeeds provided the commit remains reachable from the repository.

**A move to another host.** Some servers cannot fetch a commit by SHA, and AWS CodeCommit is one of them. If the repository lived there, `release-3` would have to keep existing, and the pinned commit would have to be reachable from it.